**Is it safe to match on a model group's name, like `Claude Sonnet 4.x`, in my Terraform logic?**

No, that name is not stable. In the `anthropic_workspace_rate_limits` data source of the Anthropic Terraform provider, `items.group.model_group` describes a family of models and has two read-only attributes. One is `display_name`, a String with the human-readable name of the model group, such as `Claude Sonnet 4.x`. It is for display only, and it may change.

The other attribute is `id`, an opaque identifier of the rate-limit group that never changes and is the same in every organization. Show `display_name` to people, and match on `id`.